Some rows in a Claude Enterprise skill usage report show an opaque id where a name would be expected. This happens with user skills, organization skills and skills delivered by plugins when calling Get Skill Usage (`GET /v1/organizations/analytics/skills`) in the Claude API with a `read:analytics` key. A readable label can be resolved for skills shared with the organization and for those from the organization's own plugin marketplaces and library. The id stays in `skill_name`, while the readable label arrives in `skill_display_name`.